# Design note: organization-level keys for a Claude Desktop MDM profile

This note lists candidate keys for an organization's Claude Desktop MDM profile, meaning the managed configuration deployed through a plist or the registry. It groups them by purpose and records the release that introduced each.

**Bootstrap configuration.** Claude Desktop can take remote configuration in JSON through bootstrap. Release v1.10628.0 (2026-06-02) introduced three keys for it. The boolean `bootstrapEnabled` turns on use of the bootstrap config, the string `bootstrapUrl` holds the bootstrap config URL, and the object `bootstrapOidc` carries the bootstrap OIDC parameters.

**Plugins.** Two keys with similar names do different jobs. `orgPluginSettings` is an object for organization plugin settings and dates from v1.8089.0 (2026-05-19). `organizationPluginsUrl` is a string for the organization plugins endpoint and came later, in v1.10628.0.

**Tools, models and modes.** From v1.8089.0, `builtinToolPolicy` is an object that holds the built-in tool policy, and `modelDiscoveryEnabled` is a boolean for model discovery. From v1.10628.0, `autoModeEnabled` is the boolean that allows Auto mode.

**Excluded.** The profile leaves out `betaFeaturesEnabled`, described as "Allow beta features". Release v1.14271.0 (2026-06-18) both introduced and deprecated it.

**Version consequence.** Three of the included keys first shipped in v1.8089.0 and five in v1.10628.0. The later of those two releases is therefore the first in which all eight existed, and it is the version to compare against when reviewing which machines should receive this profile.